**Q: We scan invoices at the highest setting our scanner offers, "just in case." The text reads fine at lower settings. Are we paying extra on the Claude API for that?**

Yes. The Claude API tokenizes vision inputs, both images and PDFs, by pixel area, at roughly one token per 28×28 patch of pixels. Cost follows resolution and ignores how much information the page holds. A high-resolution scan of an invoice costs more than a lower-resolution scan of the same invoice, even when both show identical, legible text. Every added patch of pixels adds tokens. Because that ratio is the current formula, confirm it in Anthropic's Vision documentation before you build estimates on it, then scan or downscale to the resolution the task needs.